**Reference: the Whimsical plugin's tools, compared by name**

The Claude marketplace listing for the Whimsical plugin, which creates and edits diagrams and docs in Whimsical, names 24 tools. The listing gives the names in a single list. Sorting them by the words in their names produces four groups.

**Six edit tools, one per content type.** The plugin has separate editing tools for different kinds of content: `edit_board`, `edit_doc`, `edit_mindmap`, `edit_sequence_diagram`, `edit_flowchart` and `edit_wireframe`. In this group the verb stays the same and the noun changes.

**Six resource tools.** Here the pattern is reversed, since the noun is shared and the verb differs: `get_resources`, `create_resource`, `copy_resource`, `move_resource`, `update_resource` and `delete_resource`. Only `get_resources` uses the plural.

**Two comment tools.** These are `get_comments` and `edit_comment`. The second begins with `edit_` like the first group, which makes seven names with that prefix in the full list.

**Ten remaining tools.** The rest are `search`, `fetch`, `how_to`, `add_board_content`, `layout_flowchart`, `arrange_objects`, `get_history`, `get_user_view`, `send_feedback` and `upload_attachments`.

The group sizes of six, six, two and ten add up to 24. Two content types appear in more than one tool name. Flowcharts are named in both `edit_flowchart` and `layout_flowchart`, and boards are named in both `edit_board` and `add_board_content`. Mind maps, sequence diagrams, wireframes and docs each appear in a single name.